**My MCP App dashboard feels cramped in the chat. Can Claude give it more room?**

Yes. When the conversation is too small for your MCP App, Claude can show the app in a larger area. On the web and in Claude Desktop there are two such areas: the side panel, which sits next to the conversation and leaves it visible, and full screen, which fills the chat area.

A dashboard is a good fit for the side panel, because it can stay open next to the conversation while the user continues to chat with Claude. The side panel isn't available in every organization or conversation, so check whether your organization has it before you design around it.